After months of sending research papers to Claude, a literature-review tool needs an admin screen. Its Java developer wants librarians to see which papers have been uploaded, inspect one, and remove those that are obsolete, and so far his code only knows how to upload.

The Claude Files API covers these tasks under the same entry point. In the Anthropic Java SDK (2.56.0 or later, no beta header), `client.files()` offers four methods besides `upload`:

- `.list()` lists files.
- `.retrieveMetadata(String fileId)` fetches the metadata of one file.
- `.delete(String fileId)` deletes a file.
- `.download(String fileId)` is the download method.

The last three take the file's ID as a `String`, the value that `id()` returns on the `FileMetadata` from an upload. His overview table can call `client.files().list()`, and the remove button can call `client.files().delete(fileId)`.